A customer service agent has no need for HR systems, even if its underlying service account technically permits the access. Anthropic uses this example to argue for restricting the accounts given to agents: database API access stays read-only unless writing is needed, and it reaches only the necessary data. If the agent is compromised or its credentials are stolen, the blast radius, meaning what could go wrong, is severely limited. The "Zero Trust for AI Agents" guide sums up the rule as "Least Agency and deny by default, at all times."